A protocol writer who needs to define adverse events (AEs) and serious adverse events (SAEs) places those definitions in numbered subsections rather than directly under the parent heading. The AE definition goes in 8.3.1 and the SAE definition in 8.3.2, while the heading above them, 8.3 "Adverse Events and Serious Adverse Events", receives no text of its own. This layout comes from `FDA-Clinical-Protocol-Template.md`, the template that ships with the clinical-trial-protocol skill in the anthropics/healthcare repository that Anthropic publishes on GitHub.